**Switching worktrees: two location rules**

Once a TypeScript Agent SDK session is already inside a git worktree, it can switch only to a worktree located under `.claude/worktrees/` of that session's repository. A first entry follows a different rule: the destination has to be registered as a worktree of the current repository or, for a multi-repo workspace, of a repository nested in it. Both rules govern the `path` field of the `EnterWorktree` tool. From a worktree session, the input has this form:

```json
{ "path": "<repo>/.claude/worktrees/<worktree>" }
```